**`TaskCreated`, `TaskCompleted` and `TeammateIdle`**

`TaskCreated`, `TaskCompleted` and `TeammateIdle` are hook events found only in the TypeScript Claude Agent SDK. `TaskCreated` runs your callback when a task is created via the `TaskCreate` tool, for example to enforce task naming conventions. `TaskCompleted` runs it when a task is marked completed, for example to require passing tests before the task closes. `TeammateIdle` runs it when a teammate becomes idle, for example to reassign work or notify someone.